Kenji maintains an open-source library and has added an AI reviewer to the project. Some of its comments miss the mark, and contributors complain that the back-and-forth never seems to end. He is looking for a way to adjust the reviewer so that it flags real issues and the discussion reaches a finish.

Anthropic listed this problem among the things to be covered in its webinar "How the Claude Code team does code review," scheduled for November 18, 2026. The announced topic is how to tune AI code review with two files, `CLAUDE.md` and `REVIEW.md`. Two aims are attached to that tuning. Findings, the issues that the reviewer reports, should stay accurate. Review rounds should converge, settling toward an end instead of continuing indefinitely. Those two aims correspond to Kenji's off-target comments and his contributors' endless exchanges.